To put an attendee into a Zoom meeting from a macOS Meeting SDK app, the work begins on the backend, which supplies a short-lived signature. SDK initialization and authentication come next, and the app checks the result of the callback. Joining then uses two values, the meeting number and the passcode. The last step is registering the required meeting delegates, which must happen before the user interacts. This four-step order is the join (attendee) flow of the macOS Join/Start Pattern, an example in the Zoom plugin for Claude in anthropics/knowledge-work-plugins.